**Reading the response from Claude Tag's workspace list**

Code that parses the reply of `GET /v1/organizations/claude_tag/slack_workspaces`, the beta Claude Tag endpoint of the Claude API, finds two top-level fields: `data` and `next_page`. Every item in `data` carries an identifier in `id`, timestamps in `created_at` and `updated_at`, configuration in `settings`, Slack's own identifier under `slack`, and the origin of each setting in `sources`. The `type` field is always `"slack_workspace"`. These items are `BetaClaudeTagSlackWorkspace` objects.